A startup's CTO understands the general recipe for porting a codebase, but he wants to know what it means for his directories and his modules, with costs he can audit.

The feasibility prompt in Anthropic's Claude Code Migration Kit (`prompts/00-feasibility.md`) has Claude instantiate the kit's six migration steps for the specific repository. For each step, the report says what it concretely means there and which of the kit's prompts runs it, with the blanks filled in with the repo's paths and units of work.

The survey is read-only, so some steps need analysis that can't be done yet. In those cases the filled-in prompt is the answer, not a guess. Cost appears as a visible multiplication, units of work × per-unit estimate, or else as the word "unknown."